Nutrient DWS is a plugin listed on the Claude marketplace, at claude.com/marketplace/plugins/nutrient-dws. Its listing sums up its job in one line: "Process, sign, redact, and transform documents from Claude Desktop using Nutrient." The plugin is therefore tied to two things: Claude Desktop, where the user works, and Nutrient, which is used for the document handling. The four actions it advertises are processing, signing, redacting and transforming documents.